**Have a setup token for our Claude Enterprise MCP tunnel. How do I load it into the cluster?**

Store it in a Secret called `tunnel-setup`, under the key `setup-token`, in the install's namespace (`mcp-tunnel` here). The setup component uses this token to add its certificate authority to the tunnel. Run the following in bash or zsh. The first line removes any earlier copy of the Secret, and the subshell reads the token from a silent prompt and passes it to `kubectl` on standard input.

```bash
kubectl -n mcp-tunnel delete secret tunnel-setup --ignore-not-found
(
  printf 'Setup token: '; read -rs TOKEN; echo
  [ -n "$TOKEN" ] && printf %s "$TOKEN" |
    kubectl -n mcp-tunnel create secret generic tunnel-setup \
      --from-file=setup-token=/dev/stdin
)
```

Paste the token when asked. On success, `kubectl` prints `secret/tunnel-setup created`.